**Runbook entry: the agent lost a value that a tool returned earlier**

*Applies to:* long-running Claude API agents on Claude Opus 5.6 or Claude Sonnet 5.6 that use context editing (beta `context-management-2025-06-27`) with the `clear_tool_uses_20250919` strategy.

*Symptom:* Early in a run, a user-defined tool called `get_build_config` returned a version number. Many turns later the agent no longer has the number.

*Likely cause:* Context editing prunes stale tool results and thinking blocks from the transcript. The turns keep their structure, but cleared content is deleted and nothing is written in its place. Compaction is the feature that summarizes; context editing does not. Claude Opus 5.6 and Claude Sonnet 5.6 get no warning ahead of the clearing, so the value can vanish before the model has stored it.

*Checks:*

1. Confirm that `context_management.edits` lists `clear_tool_uses_20250919`, the strategy that clears old tool results.
2. Look for `clear_tool_inputs: true` on it. This optional setting widens the clearing to the parameters of `tool_use` blocks, which would explain an agent that has also lost what it asked the tool for.
3. Ask whether the output was really stale. The feature is meant for tool outputs that are no longer relevant, and a build configuration needed until the end of the run does not fit that description.

*Remedies:* Two safeguards exist. Listing `get_build_config` in `exclude_tools` is the first. The second is a test that runs the agent long enough for clearing to happen and confirms that the model wrote the version number to memory beforehand.